# The secrets file and the request hook of the self-hosted Agent Proxy

The self-hosted Agent Proxy for Claude Code sessions can depend on two things that the operator supplies. The secrets file holds entries, each with an id, that credentials point to through secret references. The request hook is a file named `request` in the proxy's hooks folder. Each fails in its own way at start and during traffic.

At start, a faulty secrets entry produces `secret config: entry <n> of <m> (ids sorted)`. The number counts entries in id order, so sort the ids before counting, fix that entry, and restart the proxy. An absent hook produces `agent_proxy_hook_missing`, which means that the proxy found no `request` file or no hooks folder at all. The proxy then runs without a request hook. Install the hook, read it, and restart the proxy.

During traffic, a failing hook causes requests to be answered 503 and writes `agent_proxy_hook_failed` lines. The `reason` field of each line is one of `start`, `exit`, `response`, `timeout`, `busy`, `body`, `body_timeout`, `files`, or `canceled`. Running the hook on a sample request is the way to test it.

A refused request that uses a secret reference calls for four checks in a fixed order:

1. `SELF_HOSTED_AGENT_PROXY_SECRETS_FILE` is set.
2. The id is in the secrets file.
3. Its value is there and not empty.
4. The host is in the entry's `allowed_hosts`.

Changes to the secrets file or to a setting need a proxy restart. The exception is a new `file:` value, which takes effect without one.